A translation agency reaches its glossary server from Claude Enterprise through an MCP tunnel on Docker Compose. Only the domain was wrong, so after editing `.env` on the first host the developer requested no new token. She still has to clear the old domain that the setup component saved.

Because setup issues this install's server certificate, she removes the stored domain on the first host, from the deployment directory:

```bash
sudo rm data/tunnel-domain
```

Setup has to run immediately afterward. Without a setup token for the correct tunnel, she runs only this:

```bash
docker compose run --rm -T setup
```

If it fails, she corrects the setup error and repeats the command. Once it passes, she applies the change on the first host.

Research preview tunnels, which claude.ai shows with a **Beta** badge or **Beta token** or without **Connect tokens**, qualify only on release 3.0.0 or later.